**Q: We're rolling Claude Code out to a big engineering org. Can I push one central configuration that developers can't touch at all?**

Mostly, but not absolutely. Claude Code supports managed settings, which administrators deploy when an organization needs centralized control. Managed settings rank above both user settings and project settings, so they are the right place for organization-wide policy.

Two limits are worth planning around. First, a developer can still change or add to some values, so managed settings don't freeze every option. Second, server-managed settings are a client-side control, and there are cases where a Claude Code session doesn't apply them. Don't assume that every session on every machine is guaranteed to be running under your server-managed policy.